Eager input streaming, documented as fine-grained tool streaming, is a Claude API feature that applies to user-defined tools. With it, an application can show a long tool input while the model is still writing that input. As a latency lever it affects what the user sees during the wait. The streamed input can arrive as invalid JSON, a case to handle before the tool is run.